**`messages.append` with a tool result**

`messages.append` is the Python call that adds a tool result to a Claude API conversation history. The appended item is a user message whose `content` list holds a `tool_result` block. Here `messages` is the conversation so far and `tool_use` is the block in which Claude requested the call:

```python
messages.append({
    "role": "user",
    "content": [{
        "type": "tool_result",
        "tool_use_id": tool_use.id,
        "content": "15:04:22",
        "is_error": False
    }]
})
```

The block supplies the matching ID, the output as a string and the error flag.